A travel booking chatbot calls Claude through Azure, and a handful of its requests fail in ways the team can't explain. The engineer on call has been sending support timestamps and screenshots, hoping someone can work out which call went wrong.

Claude in Microsoft Foundry already labels requests for debugging and tracing. The identifiers arrive in the HTTP response headers, and two of them matter for a support case: `request-id` and `apim-request-id`, where APIM stands for Azure API Management.

The engineer should record both header values in the chatbot's logs and include the pair when contacting support. With the two values together, support teams can quickly find the request and investigate it across Anthropic's systems and Azure's systems.